**"PR Steward is already watching this PR." What now?**

*Asked for auto-fix on my pull request at claude.ai/code. Got that message, nothing happened. Meaning?*

Your request failed because PR Steward, Claude's feature for watching GitHub pull requests, already has that pull request. An auto-fix request on a pull request that PR Steward is watching doesn't go through, and at claude.ai/code the failure reads `PR Steward is already watching this PR.` If you'd prefer auto-fix from a Claude Code cloud session, turn PR Steward off for yourself: set your own PR Steward option to **Off**, which applies to your later pull requests in every repository, and also stop PR Steward on this particular pull request.